Dana is automating the connections between her warehouse company's inventory agent and its tool servers. Her script tries to manage them with the API key used everywhere else and gets nowhere. In the Claude Console she can see the entries but can't edit them.

Both symptoms follow from how MCP tunnels are controlled on Claude Platform. Tunnels are not managed with an API key. Her script needs an access token with the `workspace:manage_tunnels` scope, obtained through Workload Identity Federation.

The Console has a separate rule, based on organization role. Managing tunnels there requires the admin organization role. Dana holds the developer role, and organization developers may view tunnels in the Console without being able to change them. For a one-off edit she can ask an organization admin, and for the automation she obtains the token through Workload Identity Federation.